At a craft brewery, the batch-tracking assistant on Claude Fable 5.2 only ever appends new messages, yet one release accidentally reworded old ones and brewers saw 400 errors. A teammate suggests making such requests go through quietly, permanently.

The errors come from the prefix check, which fails when `system`, `tools`, or earlier messages change mid-conversation and thinking blocks are then sent back. The `thinking.block_binding.prefix_mismatch_behavior` setting decides what happens next. Its default, `"error"`, is the right production value here, since a mismatch in this app can only mean a bug in the code.

Setting `"drop_block"` drops the affected blocks and continues without that reasoning. It requires `thinking-binding-controls-2026-08-01` in the `anthropic-beta` header. The team can use it to keep brewers working while the faulty edit is repaired, then return to `"error"`. As a long-term setting it is a poor choice, because dropping blocks can raise output tokens.